`.github/egress-firewall.yaml` is the network allow list of the anthropics/claude-agent-sdk-python repository. It lists the hosts that GitHub Actions jobs calling Claude may reach, besides any that GitHub's firewall allows by default. The repository's CLAUDE.md says to keep the setting below, since it is what makes the firewall block the remaining hosts, and to follow the file's header when adding a host.

```yaml
mode: enforce
```